# Worked example: tracing the beta header through one Managed Agents run

Take a TypeScript program that uses the Anthropic SDK with Claude Managed Agents, the beta product in which a persisted agent configuration is run in sessions, each with its own container as a workspace. The program makes five kinds of call. For each one, the question is which beta header the request carries and who puts it there.

| Step | Call | Beta header | Added by |
|---|---|---|---|
| 1. Define the agent (once, in setup) | `client.beta.agents.*` | `managed-agents-2026-04-01` | SDK |
| 2. Work with a memory store | `client.beta.memory_stores.*` | `agent-memory-2026-07-22` | SDK |
| 3. Start a session | `client.beta.sessions.*` | `managed-agents-2026-04-01` | SDK |
| 4. Attach the memory store to the session | a session call | `managed-agents-2026-04-01` | SDK |
| 5. List the session's files | `client.beta.files.list` with `scope_id` | `managed-agents-2026-04-01` | the developer |

Steps 1 and 3 need no header code. The same would hold if the program also called `client.beta.environments.*`, `client.beta.vaults.*`, `client.beta.deployments.*` or `client.beta.deployment_runs.*`, because the SDK adds `managed-agents-2026-04-01` across all six of these namespaces.

Steps 2 and 4 both involve a memory store, yet their headers differ. The header follows the kind of call. Step 2 goes through the memory store namespace and receives the memory header automatically. Step 4 acts on a session, so it stays on the general Managed Agents header.

Only step 5 asks for manual work. A listing filtered by `scope_id` requires `managed-agents-2026-04-01`, and the `client.beta.files` namespace does not supply it, so the program names it in `betas`:

```typescript
const files = await client.beta.files.list({
  scope_id: session.id,
  betas: ["managed-agents-2026-04-01"],
});
```